**Our coding tutor on the Claude API has a cached 40-message session. When a student gets stuck, how can we nudge Claude's reasoning without throwing the cache away?**

Two levers leave the prompt cache untouched. You can append per-message effort, or you can write your guidance into the latest user message, for example "Work through the recursion carefully before answering." With either one, the cached tools, system prompt and earlier messages all keep hitting.

Avoid steering through the thinking settings. They are part of the prompt, so a different `thinking.type` or `budget_tokens` makes the cached messages miss, and depending on the model the tools and system prompt can miss as well. Top-level effort isn't a safe substitute either, because changing it can miss on messages.